Counting backward two messages per turn breaks down in a database-migration agent, whose history does not alternate neatly between questions and answers. The developer wants earlier work summarized and recent work preserved, and sends thinking blocks back on a Claude model with preserved thinking.

Keep-tail compaction, a Messages API beta (`compact-2026-09-04`) on select models, allows another cut point: the end of a request the agent already made. The compaction request carries exactly that earlier request's `messages`, together with `"compaction": { "type": "summarize" }`. Everything the history has gained since then becomes the tail, sent unchanged after the returned summary block. This boundary meets the kept-thinking condition on where the cut falls, though the other conditions for kept thinking still apply. Each tool call and its result must also land on the same side of the cut.